The `runner-scaffold.mjs` template in the Claude API skill gives a Claude app eval eight behaviors that the developer does not have to write:

- Filenames are rep-aware (a rep is one repeated run of a case), and runs can resume.
- Frozen pairwise references are handled.
- `_state.json` is read-only.
- Backoff is jittered.
- Each case has a wall-clock ceiling.
- The served model is asserted.
- A harness-integrity gate guards the run.
- Failures go to a sidecar file.